**US dollar cost per session idle over ten minutes**

One row for every session that has been idle longer than 600 seconds, each holding the US dollar cost its Claude Code process has tallied up to now: that is the output of this Prometheus query for Claude Code self-hosted environments, which are in public beta on Team and Enterprise plans.

```text
sum by (ccr_session_id) (claude_code_cost_usage_total) and on (ccr_session_id) label_replace(claude_code_self_hosted_runner_session_idle_seconds > 600, "ccr_session_id", "cse_$1", "session_id", "session_(.*)")
```

No particular `--capacity` value is required on the runner. Another Claude Code metric can be joined the same way by substituting its name for `claude_code_cost_usage_total`.